**System content later in a conversation, output token detail and system stream events**

Placing a system block in the middle of a conversation has been supported by the Anthropic TypeScript SDK since 2026-05-28. Details about output tokens appeared in the usage data on that date too, under `usage.output_tokens_details`, and both changes were in version 0.100.0. Handling system messages as events in a stream took until 2026-06-24, when the client in version 0.106.0 gained support for `system.message`.